Dario, a game designer, gave the Code tab of the Claude Desktop app a backdrop through his Claude Code mod, then set custom text colors for the conversation. The backdrop appears, but his text colors don't.

Over a backdrop, a text color shows only on a background that's solid or nearly solid. The fix lives in the `style` object passed to `$.theme.set`, which needs Claude Code v2.1.329 or later in the Code tab. He sets a solid `backgroundColor` on `UserMessage`, `AssistantMessage`, and `ToolUse` (a tool call's row) wherever their text is colored:

```javascript
const style = {
  UserMessage: { backgroundColor: '#1d5fd1', color: '#ffffff' },
  AssistantMessage: { backgroundColor: '#e9e9ec', color: '#1c1c1f' },
}
```

The rule also covers colors set indirectly. A `color` on `Text` or `Heading` needs the same solid backgrounds on the parts it reaches. The style and backdrop go in one `$.theme.set` call.